**Which Claude models work with SDK middleware? We still run some 4.x models next to the newer ones.**

Anthropic SDK middleware, the hook for intercepting and modifying requests and responses, supports 4.x models as well as newer ones. The full list by family is:

- Fable: `claude-fable-5-2`, `claude-fable-5-1`, `claude-fable-5`
- Mythos: `claude-mythos-5-2`, `claude-mythos-5-1`, `claude-mythos-5`, `claude-mythos-preview`
- Opus: `claude-opus-5-6`, `claude-opus-5-5`, `claude-opus-5`, `claude-opus-4-8`, `claude-opus-4-7`, `claude-opus-4-6`, `claude-opus-4-5-20251101`
- Sonnet: `claude-sonnet-5-6`, `claude-sonnet-5-5`, `claude-sonnet-5`, `claude-sonnet-4-6`
- Haiku: `claude-haiku-5-5`, `claude-haiku-4-5-20251001`

Compare your model IDs with these strings exactly. Two of them include a date suffix: `claude-opus-4-5-20251101` and `claude-haiku-4-5-20251001`.